# Feasibility check: how much Claude Tag credential work can you automate?

Before you budget time for automating the credentials in a Claude Tag Bundle (the secrets that let Claude call outside services from Slack), work down through four levels.

**Level 1: the organization.** The Claude Tag API is in beta and open only to Claude Enterprise organizations. Among those, some have restricted changes and can't add or update credentials through the API. Organizations that store data outside the US belong to that group. A rotation is an update, so such an organization can't rotate through this API.

**Level 2: the Bundle.** Certain Bundles accept changes in claude.ai alone. One example is the Bundle that a Claude Tag on-call setup attaches. Leave those out of the project's scope and assign their changes to someone who works in claude.ai.

**Level 3: the credential.** List the Bundle's credentials and look at `read_only`. Where it's `true`, the API can neither update nor delete the entry, and an admin has to remove it in claude.ai. Any other credential is deleted by sending its ID.

**Level 4: the key.** Changes require an Enterprise Admin API key with the `write:claude_tag` scope. That scope reaches past the credentials your automation created: it can also update or delete ones that people added outside the API, provided they aren't read-only. Decide in advance on the small set of holders for such a key. An audit that only lists credentials needs `read:claude_tag`.

A Bundle and credential that clear the first three levels are candidates for automation, and the fourth level determines who may run it.